**Q: Can I poll `updated_at` to catch every change to a plugin?**

Not every change. On a `BetaPlugin` object in the Plugins API (Claude Enterprise organizations only), `updated_at` is an RFC 3339 date-time such as `2026-03-14T09:26:53.589793Z`. It moves whenever the served version, the one claude.ai gives to members, changes. Pinning an unpinned Plugin to the version it already serves counts as such a change. A new version normally moves it as well, although one saved in claude.ai that waits for its content scan may not move it at storage time. Edits to the Plugin's installation settings or to its shares leave `updated_at` where it was, so polling this field will miss them.